A project manager at a bike-rental company has to turn "add Zoom's chat bot" into ordered tickets for a sprint, and she doesn't know what comes first.

The `build-zoom-virtual-agent` skill in the partner-built Zoom plugin for Claude (`anthropics/knowledge-work-plugins`) gives a common lifecycle for Zoom Virtual Agent in six steps:

1. Configure a campaign or entry ID in Virtual Agent admin.
2. Initialize the SDK in a web or WebView container.
3. Wait for readiness before calling APIs.
4. Register bridge handlers when native orchestration is needed.
5. Handle the conversation lifecycle and UI state.
6. End the chat and clean up listeners.

Her first ticket is therefore admin configuration, ahead of any SDK code. The fourth step is conditional, so she includes that ticket only if native orchestration is needed. The last ticket has two parts: ending the chat and cleaning up listeners.